**`profile_id` names the Bundle**

`profile_id` contains the `id` of a Claude Tag Bundle. It is present on Claude Tag's Activity Feed events whose names start with `ccr_agent_proxy_`, which are the profile, credential and rule events. Some events for replaced secrets are the exception to this rule. The Claude Tag API has beta status and is available to Claude Enterprise organizations only.